A copyright range of "2026-present" begins in 2026 and needs a rule for what "present" means. In the README of the S&P Global plugin, that rule is the timestamp of the repository's most recent commit, the repository being Anthropic's anthropics/financial-services on GitHub. The copyright holder named alongside this date range for the partner-built plugin is Kensho Technologies, LLC.